**Q: Which support does Anthropic's differentiation skill reach for first on a sequencing task, a document analysis, a map task or a civic argument?**

A: The social studies reference of `k12-lesson-differentiation` maps each thinking type to a primary scaffold, meaning the main support chosen for the task. Chronological reasoning or sequence gets an annotated timeline or a cause-effect chain organizer. Primary source analysis gets a guided annotation frame, either SOAPS (Source, Occasion, Audience, Purpose, Subject) or HAPP (Historical context, Audience, Purpose, Point of view). Geographic or spatial reasoning gets a labeled map with structured guiding questions. Civic argument or claim-based reasoning gets a CER (Claim-Evidence-Reasoning) frame.